A `searchset` Bundle is the response shape that the pagination reference of the `fhir-developer` skill, part of Anthropic's Claude for Healthcare plugin, gives for a FHIR search. The resource declares `"resourceType": "Bundle"` and `"type": "searchset"`. It then holds a `total` count, a `link` array whose objects each have a `relation` and a `url`, and an `entry` array of results.

```json
{
  "resourceType": "Bundle",
  "type": "searchset",
  "total": 150,
  "link": [
    {
      "relation": "self",
      "url": "https://fhir.example.org/Patient?name=Smith&_count=10"
    },
    {
      "relation": "next",
      "url": "https://fhir.example.org/Patient?name=Smith&_count=10&_offset=10"
    }
  ],
  "entry": [
    {
      "fullUrl": "https://fhir.example.org/Patient/123",
      "resource": { "resourceType": "Patient", "id": "123" },
      "search": { "mode": "match" }
    }
  ]
}
```